# Stateless Streamable HTTP in the MCP Apps quickstart server

`StreamableHTTPServerTransport` with `sessionIdGenerator: undefined` gives the JavaScript MCP Apps quickstart server a transport with no sessions. Every MCP message arrives as a POST to `/mcp`, and each request gets a fresh server from `buildServer()`, the function that registers the tool and resource. GET and DELETE on `/mcp` return 405. Adding an MCP App (interactive UI rendered inside a Claude conversation) changes none of this: everything below `buildServer()` matches the first MCP server quickstart.

```js
const app = createMcpExpressApp();
app.post('/mcp', async (req, res) => {
  const server = buildServer();
  const transport = new StreamableHTTPServerTransport({ sessionIdGenerator: undefined });
  res.on('close', () => { transport.close(); server.close(); });
  await server.connect(transport);
  await transport.handleRequest(req, res, req.body);
});
```